**Tidying up after the dice example**

After a lunchtime workshop, Daniel has finished the "Build your first MCP server for Claude" quickstart. One terminal is still occupied by `node server.mjs`, and `claude mcp list` in Claude Code still shows an entry named `quickstart`. He wants both gone.

Cleanup takes two steps. First, he presses `Ctrl+C` in the terminal running the MCP server, the small program that offered Claude the `roll_dice` tool. Second, he removes the registration from Claude Code, Anthropic's command-line coding tool:

```bash
claude mcp remove quickstart
```

He must run this from the `mcp-quickstart` folder, since `claude mcp add` saved the server for that project folder by default. Claude Code confirms the removal with:

```text
Removed MCP server "quickstart" from local config
```